Marta runs a small bakery and wants two promos in which an AI presenter speaks her script to camera: a ten-second teaser and a one-minute explainer. She assumes that the two lengths call for two different workflows.

They do not, according to the QuickDesign skill in the anthropics/claude-plugins-community GitHub repository. Its file `pipelines/ugc-video.md` calls itself the official method for producing talking-avatar and UGC (user-generated content) promo videos with the QuickDesign CLI, published on npm as `@quickdesign/cli`. The file says: "Use it for any spoken-script video, regardless of total length." Both of Marta's videos have a spoken script, so both follow this pipeline, which assumes the Seedance 2.0 reference-to-video model throughout. She can install the CLI like this:

```bash
npm install -g @quickdesign/cli
quickdesign init
```